**Q: Can a runner take session config from somewhere other than `~/.claude/`? Or from nowhere?**

A: Both are possible with the `SELF_HOSTED_RUNNER_HOST_CONFIG_DIR` environment variable. By default, a Claude Code self-hosted runner seeds each session's config directory from a snapshot of the host's `~/.claude/`, which supplies the user-level `settings.json`, `CLAUDE.md`, hooks, agents, commands, and skills. Set the variable to another path and the runner seeds from there instead. Point it at an empty directory and seeding is disabled. The runner captures its snapshot once at startup, so config changed on a running host needs a runner restart to take effect. Self-hosted environments, which run Claude Code cloud sessions on your own infrastructure, are in public beta on Team and Enterprise plans.